# Diagnosing a `PreSkillShellCommand` hook in Claude Code

`PreSkillShellCommand` runs before an injected command, meaning a shell command executed while a skill loads. The checks below cover the ways it misbehaves.

### A dialog says `Unknown hook event "PreSkillShellCommand" was ignored`
The hook reached a settings file before Claude Code was updated. A version such as v2.1.331 shows this warning whenever an interactive terminal session opens. The event exists from v2.1.332, in the desktop app and VS Code extension as well, and older versions run injected commands with no call to the hook. Update, and use `requiredMinimumVersion` if a floor must be enforced.

### Every matched command is blocked
Look at the hook's type. Claude Code can't run a `prompt` or `agent` hook on this event, and it responds by blocking each command that the hook matches. Switch to `command`, `http`, or `mcp_tool`.

### The hook runs but nothing is stopped
An async hook has no power to block. Make it non-async.

### The hook is skipped on some loads
It is probably defined in the skill's frontmatter. Those hooks don't apply to the skill's injected commands on its first load in a session or when it loads inside a subagent. A forked skill's injected commands also go without hooks from its frontmatter and from its subagent's definition. Move the hook to a plugin or a settings file such as managed settings.

### Confirming the fix on macOS or Linux
With the sample `block-rm.sh` script registered, put the single line `` !`echo 'rm -rf'` `` in `.claude/skills/hook-test/SKILL.md`. It is read-only, needs no approval and deletes nothing. Typing `/hook-test` in a terminal session should display `Not run in /hook-test: echo 'rm -rf' (blocked by hook: Destructive command blocked by hook)`.